**Q: Repository IDs are numbers, so shouldn't I write `"repository_id": 123456789` without quotes in my federation rule?**

Keep the quotes. In a Claude API federation rule, `match.claims` is a map of string values, and only string-valued JWT claims can be matched with it. IDs that look numeric are therefore written as strings in the body of `POST /v1/organizations/federation_rules`:

```json
"match": {
  "claims": {
    "repository_id": "123456789",
    "repository_owner_id": "987654321"
  }
}
```

Each pair is an exact match against a top-level claim. For a claim whose value in the token is not a string, use `match.condition` instead. That field takes a CEL expression that must evaluate to a boolean and may reference only the `claims` variable.